`videosdk-linux-gtk-quickstart` is the Linux GTK sample project for the Zoom Video SDK that the partner-built Zoom plugin describes. It builds a binary called `SkeletonDemo`. Its code is spread over these files:

- `zoom_v-sdk_linux_bot.cpp` holds the main entry and the GTK UI.
- `VideoRenderer.h/cpp` does SDL2 video rendering.
- `VideoDisplayBridge.h/cpp` is the bridge from the SDK to the renderer.
- `PreviewVideoHandler.h/cpp` handles self video.
- `RemoteVideoRawDataHandler.h/cpp` handles remote video.